A support report about thinking on the Claude API has two parts. The first is `request-id`, a header on the response to the problem request. The second is the error message, copied in full. For an error such as the one below, that means sending the entire line as you received it, including the path at the start, not just the last two words:

```text
messages.{i}.content.{j}.thinking.signature: Field required
```